**Q: Numbers and booleans in MCP param headers: what format?**

They appear as plain text. MCP SEP-2243 (created 2026-02-04) lets a server mark a tool parameter with `x-mcp-header` so the client copies its value into an `Mcp-Param-{Name}` header on the Streamable HTTP transport. The value encoding test cases give these results for `true`, `false`, the integer `42` and the floating-point number `3.14159`:

```
Mcp-Param-Flag: true
Mcp-Param-Flag: false
Mcp-Param-Count: 42
Mcp-Param-Value: 3.14159
```

None of them has quotes or the `=?base64?{value}?=` wrapper that the proposal uses for unsafe strings, and the booleans are lowercase. SEP-2243 shows the design at finalization, so the current MCP specification decides any later differences.